Cutting spend on a Sonnet workload can tempt a developer to reach back for an earlier version, on the assumption that older means cheaper. On the Claude API, a request for the "cheapest sonnet" is not resolved that way. It is treated the same as a request for the "latest" or "newest" Sonnet, or any other adjective attached to the Sonnet name. All such phrasings end at Claude Sonnet 5.6, and the model ID to use is `claude-sonnet-5-6`.